**If I send my admin key as a Bearer token, will federation rules accept it?**

*Anthropic's federation rule endpoints turned down my `sk-ant-admin` key in `x-api-key`. I read that they want `authorization: Bearer`, so can I just move the key to that header?*

Moving it won't help, because the kind of credential is the problem and the header isn't. In the Admin API, the endpoints for service accounts, federation issuers and federation rules reject every API key, Admin API keys included. They require an OAuth token with the `org:admin` scope. Send that token as `authorization: Bearer` in raw HTTP, or export it as `ANTHROPIC_AUTH_TOKEN` for the SDKs and the `ant` CLI. Leave `ANTHROPIC_API_KEY` unset in that shell, since the key is used when both variables are set.